Six is the number of built-in templates offered to a user who wants an interactive HTML explorer for design, data, learning, review or code. The choices are named Code Map, Concept Map, Data Explorer, Design Playground, Diff Review and Document Critique. All six belong to the Playground plugin in the Claude marketplace, which turns a request into a self-contained HTML file with visual controls and a live preview.